When a person asks about DRC or ERC findings, Gerber files, drill files or a parts list from a KiCad design, one component of a Claude marketplace plugin is intended to come into use. The same holds ahead of checking a KiCad board or schematic, and ahead of ordering a printed circuit board. That component is `kicad-checks`, which is included in the PCB Checker for KiCad plugin listed on claude.com.